A freelance developer, Hana, has a Node script inside her Claude Code plugin that runs as a server and needs an API key. She wants to know how to say which program to run, which file to hand it, and how to supply the key.

The plugin-structure skill in Anthropic's plugin-dev plugin shows an example MCP server definition, the JSON that goes in `.mcp.json` or inline in `plugin.json`. Each named server sits under an `mcpServers` key and has `command`, `args` and `env` fields:

```json
{
  "mcpServers": {
    "server-name": {
      "command": "node",
      "args": ["${CLAUDE_PLUGIN_ROOT}/servers/server.js"],
      "env": {
        "API_KEY": "${API_KEY}"
      }
    }
  }
}
```

The `command` is `node`, and `args` locates the script through `${CLAUDE_PLUGIN_ROOT}`, the environment variable for paths inside a plugin. The `env` field sets `API_KEY` to `${API_KEY}`. Hana swaps in her own server name and script path.